Whether Claude Desktop can import cookies from other browsers is set at the JSON path `builtinBrowser.dataImportEnabled`, which plist and registry deployments call `builtinBrowserDataImportEnabled`. Whether members may add files by typing @ is set at `mcp.fileMentionsEnabled`, known in MDM (mobile device management) form as `mcpFileMentionsEnabled`. Each takes a boolean, and each first shipped in v20.12914.0 (2026-12-31). This example allows @ file mentions:

```json
{
  "mcp": {
    "fileMentionsEnabled": true
  }
}
```